A freelance developer named Ines built a small tool that lets a tutoring company's students join Zoom lessons from the company's website. It worked in a demo, and now it fails, and she wants help finding the fault instead of advice on starting over.

Her case is what the debug-zoom-integration skill covers. The skill belongs to the partner-built Zoom plugin in the GitHub repository anthropics/knowledge-work-plugins, at `partner-built/zoom-plugin/skills/debug-zoom-integration/SKILL.md`. The Zoom plugin is a Claude plugin for planning, building and debugging Zoom integrations, and this skill handles one part of the debugging work: fixing broken Zoom implementations quickly. Its instruction is, "Use this skill when the user already built something and it is failing." Ines has existing code and a failure, so the skill fits. To get it, she installs the Zoom plugin directory as a local Claude plugin.